**Building a voice assistant with ElevenLabs and Claude**

A voice assistant of this kind turns spoken input into text, produces a reply, and turns that reply back into audio. The ElevenLabs <> Claude cookbook, kept in the `third_party/ElevenLabs` folder of Anthropic's `anthropics/claude-cookbooks` GitHub repository, divides that work between two providers. ElevenLabs handles the speech processing and Claude writes the responses. The cookbook's aim is low latency, meaning a short wait before the user hears an answer, and it gets there by optimizing progressively for real-time performance.

According to the cookbook, ElevenLabs provides AI-powered speech-to-text and text-to-speech APIs for creating natural-sounding voice applications. Its advanced features include voice cloning and streaming synthesis.

The cookbook has two pieces. The first is the Low Latency Voice Assistant Notebook, an interactive tutorial that builds the assistant step by step and shows ways to minimize latency through streaming. The second is the WebSocket Streaming Script, which the cookbook calls a production-ready conversational voice assistant, with continuous microphone input, gapless audio playback and the lowest possible latency using WebSocket streaming. Readers are advised to set up the environment first, work through the notebook next, and run the script last.

Within the notebook, a reader learns to transcribe speech with ElevenLabs, to generate Claude responses and measure their latency, and to stream text-to-speech so that audio starts playing sooner. It also shows how streaming reduces time-to-first-token, the delay before the first piece of a response arrives. Every step comes with performance metrics and comparisons, so the effect of each optimization is visible.